# Design note: reopening Claude Code plugins after a lockdown

**Context.** A fleet has run with `strictKnownMarketplaces` set to `[]` in Claude Code managed settings, which locks out every plugin marketplace, the official one included. The plan is to reopen access and settle how plugins update.

**Registration.** Editing the allowlist isn't sufficient. Claude Code records a blocked attempt on any machine that ran under a policy blocking the official marketplace, and it makes no new attempt when the policy changes. Such a machine regains the marketplace in only three ways: through an `extraKnownMarketplaces` entry, through an `enabledPlugins` entry for one of the marketplace's plugins, or through a manual `/plugin marketplace add`. This design uses the first.

**Updates.** Update policy has three possible scopes: one marketplace, the whole fleet, or user groups by way of release channels. Auto-update itself runs in the background after startup, for those marketplaces that have it turned on. This design works per marketplace:

```json
{
  "strictKnownMarketplaces": [
    { "source": "github", "repo": "anthropics/claude-plugins-official" },
    { "source": "github", "repo": "your-org/your-marketplace" }
  ],
  "extraKnownMarketplaces": {
    "claude-plugins-official": {
      "source": { "source": "github", "repo": "anthropics/claude-plugins-official" }
    },
    "your-marketplace": {
      "source": { "source": "github", "repo": "your-org/your-marketplace" },
      "autoUpdate": true
    }
  }
}
```

**Consequences.** Because the managed entry for `your-marketplace` sets `autoUpdate`, a user who toggles it in `/plugin` is refused with an error starting `Auto-update for '<name>' is set by`. A value of `false` would lock the toggle equally. The official marketplace's entry omits the field, so each user's toggle for it persists. This allowlist has no `{ "source": "skills-dir" }` entry, so skills-directory plugins don't load under it.